**Q: How does a general-purpose Claude get tailored to one particular law firm or legal department?**

Anthropic's guide to Claude for the legal industry describes three building blocks, each with its own job.

- **Connectors** give Claude access to the firm's matter data.
- **Skills** teach Claude how to complete specific legal tasks in a repeatable way.
- **Plugins** bundle skills, subagents and connectors into installable packages for a specific practice area.

Subagents, which plugins can include, are narrowly scoped helper agents that Claude delegates to mid-task. A connector therefore supplies the data, a skill supplies the method, and a plugin packages these pieces for installation.